# Worked example: a first session with the IP Counsel Plugin

Suppose an in-house lawyer has just installed the IP Counsel Plugin (`ip-legal`) from Anthropic's claude-for-legal repository and wants to check a proposed trademark:

```
/ip-legal:clearance "APEXLEAF"
```

Before any search, the skill reads the practice profile, the document at `~/.claude/plugins/config/claude-for-legal/ip-legal/CLAUDE.md` that describes how this practice works. All of the plugin's skills begin this way. Here the profile still holds placeholders, so the skill stops and tells her to run:

```
/ip-legal:cold-start-interview
```

The skill does not continue on generic assumptions, because the plugin's README holds that "a generic IP posture is worse than no posture."

After the interview she runs the clearance command again. What comes back is first-pass triage: a research package for an attorney to work from, which is not a clearance opinion. According to the README, the skill says this on every run. The same limit applies to `/ip-legal:fto-triage`, the freedom-to-operate skill that flags references an attorney should read before launch.

If the output depended on a default that ought to be tuned, the skill points that out to her. The profile is not fixed after the interview, and it improves as she keeps using the plugin.

Later she finds an apparent infringer and turns to the cease-and-desist (C&D) skill:

```
/ip-legal:cease-desist
```

A draft letter appears along with the approval matrix entry, and the skill then waits for the approver. It will not send the letter itself, since the README warns that "Sending a C&D starts a fight."